`change_outcome_unknown` is the error code that the Claude API's Update Workspace endpoint returns with HTTP status 503, in `error.details.error_code`. It indicates that some of the request's changes may have been saved and others not. Sending the same request again finishes the update, and the changes that were already saved aren't repeated on the second attempt.